**Q: When an MCP transport change is being designed, does anyone check that the official SDKs can actually build it?**

Yes, that is a standing link between two Model Context Protocol (MCP) groups. The official SDKs are what implement transport changes, so the Transports Working Group coordinates with the SDK WG on three things. The first is feasibility, which is exactly your concern. The second is reference implementations, and the third is rollout sequencing. The Transports group also counts it as a success criterion that transport changes affecting official SDKs are coordinated with the SDK WG and come with clear implementation guidance. SDK APIs unrelated to transports are outside the Transports group's scope.